# Questions and Answers: Using the "Picking the Right Model" Materials on Your Own Eval

**Where are the materials, and are they supported?**
They are in the `rightmodel/` folder of anthropics/cwc-workshops, Anthropic's GitHub repository of Code with Claude workshop materials. The license is Apache-2.0. The folder is not maintained and does not take contributions.

**What is the workshop meant to show?**
It demonstrates Claude Code using a SKILL, `eval-audit-and-sweep`, on an LLM evaluation suite. An audit checks the existing suite for reliability issues. A sweep runs it across models and the inference parameters extended thinking and effort, looking for the configuration with the best quality-per-dollar and quality-per-second for your task.

**How does Claude Code get access to both the skill and my eval?**
For the sweep's Option A, the route for people who bring an eval, there are two ways. You can copy `.claude/skills/eval-audit-and-sweep/` into your eval's repo, or launch Claude Code from the workshop folder and `--add-dir` the eval.

**What do I paste to run the sweep?**

> Use the eval-audit-and-sweep skill on this repo. Skip the audit and go straight to the sweep. Find the eval entrypoint, patch in the thinking and effort knobs, confirm the model list and trial count with me, then run the full grid and generate the plots.

**How is the audit run?**
With the skill installed, open Claude Code in the eval repo and paste the audit prompt from the workshop README. That prompt has Claude walk through task design, harness design, metrics hygiene and grader design. It also asks for citations of specific files and task IDs, and for an offer to fix anything small that turns up.